**Stable extensions change with core revisions (SEP-3392)**

SEP-3392 (Extension Lifecycle, created 2026-09-25) allows a Stable Model Context Protocol (MCP) extension to change only by publishing a new revision together with, or after, a new core protocol revision. Implementers get known dates for behavior changes. Every request declares its protocol revision, so a change can take effect without breaking peers on an earlier one. The rule matched existing practice: `ext-skills`, for instance, pinned its stable specification to `2026-07-28`. Editorial fixes that alter no requirement on any implementation remain allowed at any time.